# Questions and Answers: Starting Claude Code Inside a Package Directory

These answers assume a monorepo with `packages/api/`, `packages/web/`, and `packages/shared/`, and a Claude Code session launched from `packages/api/`.

**Which CLAUDE.md instruction files load?**
The root file and `packages/api/CLAUDE.md`. Files belonging to sibling packages are skipped.

**Should I set `claudeMdExcludes` to hide the siblings' files?**
Not for this session, since those files are out of scope already. If you sometimes launch from the repository root as well, put `claudeMdExcludes` in the root's `.claude/settings.local.json`.

**Which skills can Claude choose from?**
Skills are on-demand instructions stored under `.claude/skills/`. In scope are those in `packages/api/`, in every parent directory up to the repository root, and at the user and enterprise levels.

**How do I bring in the skills from `packages/shared/`?**
Add the directory at launch, and its skills load too:

```bash
claude --add-dir ../shared
```

**Where should a deploy checklist used by all three packages live?**
In the repository root's `.claude/skills/`. Skills placed there load from any starting directory, which suits shared material such as checklists and PR conventions.

**Does `packages/api/.claude/settings.json` still apply after Claude creates a worktree?**
No. The working directory inside the worktree is the worktree root, so that file is not loaded. An `additionalDirectories` entry is unnecessary there because sibling packages are already within reach. Rules that block file reads, such as `Read(./**/dist/**/*)` in `permissions.deny`, must be repeated in the root `.claude/settings.json` for worktree sessions to pick them up.